**Can the GoDaddy plugin for Claude actually create new things in my store, or does it just edit what's already there?**

It can create them. The GoDaddy plugin lists seven creation tools for a store:

- `create_store_collection`
- `create_store_location`
- `create_store_product`
- `create_store_products`
- `create_store_variant`
- `create_store_variants`
- `create_store_variant_price`

Going by the names, these cover collections, locations, products, variants and variant prices. Products and variants each appear in both a singular and a plural form. The listing describes managing an existing storefront as a feature for people who are already GoDaddy customers.